Supported models for Claude structured outputs, the stable feature that constrains output to a JSON schema, fall into five families.

- Fable: `claude-fable-5-2`, `claude-fable-5-1`, `claude-fable-5`
- Mythos: `claude-mythos-5-2`, `claude-mythos-5-1`, `claude-mythos-5`, `claude-mythos-preview`
- Opus: `claude-opus-5-6`, `claude-opus-5-5`, `claude-opus-5`, `claude-opus-4-8`, `claude-opus-4-7`, `claude-opus-4-6`, `claude-opus-4-5-20251101`
- Sonnet: `claude-sonnet-5-6`, `claude-sonnet-5-5`, `claude-sonnet-5`, `claude-sonnet-4-6`
- Haiku: `claude-haiku-5-5`, `claude-haiku-4-5-20251001`